**Refused `$.session.send` results**

`$.session.send` in the Claude Code mods API resolves with `isDelivered: false` when refused, and the wording depends on the recipient. A subagent that finished isn't resumed, while a subagent that's still running receives the message. An agent team teammate isn't messaged. Below, `<id>` is the subagent's id, `<name>` is the teammate's name, and `<reason>` after a user interruption (Claude Code v2.1.304 or later) is `the session was stopped and nobody has sent input since`.

```javascript
// To a subagent that finished
{ isDelivered: false, reason: 'Agent "<id>" was not resumed: <reason>.' }

// To an agent team teammate
{ isDelivered: false, reason: 'Teammate "<name>" was not messaged: <reason>.' }
```